**`thinking: {type: "between_tools"}`**

`thinking: {type: "between_tools"}` is a request setting that turns off up-front thinking. Whether a given model accepts it can be read from the Models API, which began reporting this on October 15, 2026. Either endpoint returns the information:

```
GET /v1/models
GET /v1/models/{model_id}
```

In the response, the field to read for each model is `capabilities.thinking.types.between_tools`.